Two MCP (Model Context Protocol) community groups, the Security Interest Group and the Tool Annotations Interest Group, jointly hold an unresolved question: is a declared capability a hint, or is it a contract? The item is open and nobody champions it at present. On the Security Interest Group's agenda it is titled "Capability declarations: hints or contracts".